**Q: Advolve is a small company, so I assume its customers are small businesses too. Right?**

Not going by the clients its co-founder named. Anthropic does list Advolve's company size as small, but the case study says the effectiveness of Advolve's Claude-orchestrated advertising system attracted major enterprise clients. Co-founder João Sobreira said, "We're trusted by some of the largest companies in Brazil, such as iFood and Cogna, validating our impact and scalability." iFood and Cogna are the two clients he named, and he offered them as examples of a larger group. Sobreira also described the platform as managing multi-million dollar advertising budgets.